**Code review question: a teammate pulls MCP images out by fixed index. What's the sturdier pattern in Python?**

Check `type` at two levels. With Claude's MCP connector (beta) and the `mcp-client-2026-11-21` header, a Messages API response can open with `mcp_tool_listing` blocks, which record a server's tools, so the tool's output has no fixed position. Inside the `mcp_tool_result` block, an image that the API omitted is replaced by a `text` block. Given `response` from `client.beta.messages.create`:

```python
images = [
    part
    for block in response.content
    if block.type == "mcp_tool_result"
    for part in block.content
    if part.type == "image"
]
```

The first condition finds the tool results, and the second confirms that each item really is an image before anything reads it. Handle an empty list too.